**Refusal or outage? Reading a connection-time failure**

An agent that authenticates as itself can lose access to an MCP server at connection time for two distinct reasons: its grant or token is refused, or the endpoint that issues tokens is unavailable. Claude Managed Agents lets the turn proceed without the server's tools and emits `session.error`. For workload authorization grants (`wag` credentials, in beta), an unavailable token endpoint is reported as `mcp_connection_failed_error`, and a refusal is reported as `mcp_authentication_failed_error`.